**Working across more than one folder or repository in Claude Desktop**

A task in Claude Desktop's Code tab sometimes spans more than one location, such as a frontend and a backend stored separately. When the session runs in the cloud, the user selects several repositories for it. When it runs locally or over SSH, the user adds folders to the session instead. Both approaches stand in for what a Claude Code CLI user does with the `--add-dir` flag.